Suppose one service runs on Cloud Run and another on GKE with Workload Identity, and both call the Claude API through Workload Identity Federation. Separating them is a job for federation rules, the records that match claims in a Google identity token and target an Anthropic service account. A second issuer is not the tool for it. Both services, along with anything on Compute Engine, Cloud Functions or App Engine, fall under a single registered federation issuer: `https://accounts.google.com`.